**My personal Claude account is on Gmail and my company's Team plan uses my work address. Can I close the Gmail one from the Team account's settings?**

No. Close your personal account, found under Settings > Account in a Claude Team or Enterprise organization account, is for a personal account on the same email address as the organization. When the addresses differ, log in to the personal account itself, in your case with the Gmail address, and follow the Delete your Claude account process in the Claude Help Center. The same applies to anyone who isn't in a Team or Enterprise organization at all: log in to the personal account and use Delete your Claude account.